**`m_remoteHandlers` in the Zoom Video SDK C++/CLI wrapper**

`m_remoteHandlers` is a map, keyed by user ID, that the Zoom plugin's "UI Integration Guide for Zoom Video SDK Windows" adds to `ZoomSDKManager.h` to fix the `RemoteVideoHandler` memory leak. `SubscribeToUserVideo` stores each new handler in it. `UnsubscribeFromUserVideo` looks the handler up, passes it to `videoPipe->unSubscribe(handler)`, deletes it and removes the entry.

```cpp
private:
    std::map<String^, RemoteVideoHandler*> m_remoteHandlers;

// In SubscribeToUserVideo
RemoteVideoHandler* remoteHandler = new RemoteVideoHandler(this, userId);
m_remoteHandlers[userId] = remoteHandler;  // Store for later cleanup

// In UnsubscribeFromUserVideo
if (m_remoteHandlers.ContainsKey(userId)) {
    RemoteVideoHandler* handler = m_remoteHandlers[userId];
    videoPipe->unSubscribe(handler);  // Pass actual handler
    delete handler;
    m_remoteHandlers.Remove(userId);
}
```